An unverified digest has no place in a Docker Compose upgrade of a Claude Enterprise MCP tunnel: use only digests that you verified or built yourself. The reason is that the proxy image is also run by the daily renewal. Leave alone any image that you already rebuilt on the new release and pinned, and give the remaining images their new digests. The variables involved are `TUNNEL_CLIENT_IMAGE` and `PROXY_IMAGE`, both in `.env`.